**After I inject system context, are the original instructions gone?**

*Slightly nervous question. My Claude Managed Agents agent has a long, carefully tuned system prompt. If I send one short `system.message` event, do I lose all of that and end up with only the short text?*

Your tuned prompt stays. A `system.message` event appends: its content enters the session's system context as a `role: "system"` turn, alongside the top-level prompt that came from the agent definition's `system` field. That prompt is never replaced by the event. So the message only needs to carry what is new, such as one added constraint, and there is no reason to paste the whole original prompt into it. The event is model-gated, and an unsupported primary model such as Claude Sonnet 5 rejects it.